Kwame copied an open-source note-taking plugin on GitHub, added features for veterinary clinics, and left the original project's name in the manifest. He isn't sure a copy like his can be listed at all.

Forks are allowed in the Claude plugin directory. The condition is that a forked plugin needs a name of its own. If Kwame keeps the upstream name in `plugin.json`, the developer portal marks the finding **Policy hold** under the title **Fork uses the upstream project’s name**. He could still submit, but an Anthropic reviewer would read the held version before it could go live, and the scan can raise the same hold again on each new version.

He renames the plugin after his own project before submitting:

```json
{
  "name": "pawnotes-clinic"
}
```